# Practice Problems: Comparing Languages Within One Claude Model

The figures below are zero-shot Global-MMLU scores. Global-MMLU is a multilingual version of the MMLU test set, and each score is a percentage of that model's own English result (English = 100%).

| Language | Claude Fable 5.2 | Claude Opus 5.6 | Claude Sonnet 5.6 | Claude Haiku 5.5 |
| --- | --- | --- | --- | --- |
| Chinese (Simplified) | 99.6% | 99.2% | 98.9% | 97.7% |
| Japanese | 99.5% | 99.0% | 98.7% | 97.4% |
| Korean | 99.6% | 99.0% | 98.5% | 97.0% |
| Indonesian | 99.4% | 99.2% | 98.6% | 97.1% |
| Arabic | 99.6% | 99.2% | 98.7% | 96.6% |
| Hindi | 99.4% | 99.2% | 98.8% | 96.6% |
| Bengali | 99.2% | 98.8% | 98.0% | 95.4% |
| Swahili | 99.2% | 98.4% | 97.7% | 94.0% |
| Yoruba | 98.5% | 97.2% | 95.0% | 87.0% |

**1. Is Claude Haiku 5.5 measurably weaker in Korean than in Simplified Chinese?**
No. The gap is 0.7 points, and differences under about 1 percentage point count as measurement noise.

**2. Does Claude Haiku 5.5 differ between Swahili and Yoruba?**
Yes. Seven points separate 94.0% from 87.0%, far above the noise level.

**3. Hindi and Bengali: does the answer depend on the model?**
It does. Claude Opus 5.6 shows 0.4 points, which is noise. Claude Haiku 5.5 shows 1.2 points, slightly over the approximate threshold.

**4. Which language scores lowest relative to English?**
Yoruba, on all four models in Anthropic's full table.

**5. Does the Arabic row prove that Claude Fable 5.2 outranks Claude Opus 5.6?**
No. The two percentages are measured against different English scores, and the table is not intended for ranking models.